**Security asked me which single setting keeps `ant` CLI requests on our self-hosted Claude Managed Agents server. Is it the profile from the login?**

It is the `ANTHROPIC_BASE_URL` environment variable. Set it in the terminal to the same URL that you gave `cma-server-admin login`:

```bash
export ANTHROPIC_BASE_URL=https://cma.example.com
```

The login writes an `ant` profile named `cma-server`, but that profile doesn't guarantee the destination. When the variable is missing, `ant` can send a request to `api.anthropic.com` even if you passed the profile or activated it. Whatever the request carries travels with it, including keys, secrets, and other data. Each new terminal needs the export again. Keep Claude Code and `docker compose` out of that terminal, because both read the same variable.